**Questions and Answers on Setting Up `/legal-clinic:memo`**

*What is this command?*
It runs the `memo` skill of the legal-clinic plugin in Anthropic's anthropics/claude-for-legal repository, which scaffolds a case analysis memo in IRAC form (Issue, Rule, Application, Conclusion) for law clinic students.

```
/legal-clinic:memo
```

*Can a student narrow it to one issue?*
Yes. An optional argument names a specific issue to focus on, as the skill's argument hint shows:

```
argument-hint: "[optional: specific issue to focus]"
```

*Where does it learn the jurisdiction?*
From the clinic's configuration file, `~/.claude/plugins/config/claude-for-legal/legal-clinic/CLAUDE.md`, which Claude is told to load for practice areas, jurisdiction and supervision style.

*Where do the case facts come from?*
Claude is directed to read the intake summary and the case notes. The legal questions in the memo are drawn from those same materials.

*What happens if the supervisor has written no guide?*
The skill looks in `~/.claude/plugins/config/claude-for-legal/legal-clinic/guides/<practice-area>.md` for `pedagogy_posture`, the setting that chooses among `guide`, `assist` and `teach`. With no guide file, it uses `guide`; a guide that sets no posture yields the same result.

*How should the issues read?*
As complete questions. Instead of the label "habitability," the skill's example asks, "Can the client assert a habitability defense to the eviction based on the broken heater, and if so, does it offset the rent owed?" Where a matter raises more than one issue, every issue is given a separate IRAC block.